**Tracing a month of heavy request volume to its senders**

When an organization's Claude request count for a month looks high, the next step is to see which users, service accounts, and API keys account for it. Sorting by requests instead of the default total tokens surfaces identities that call often. Each row then pairs an identity, `row.group.actor`, with its count, `row.usage.requests`. The Python call is `usage.list` in the beta Usage and Cost Analytics API, with `group_by=["actor"]` and `order_by="requests"`.

```python
client = anthropic.Anthropic()

senders = client.beta.organization.analytics.usage.list(
    starting_at="2026-09-01T00:00:00Z",
    ending_at="2026-10-01T00:00:00Z",
    group_by=["actor"],
    order_by="requests",
    limit=25,
)

for row in senders:
    print(row.group.actor, row.usage.requests)
```